Right after a member has asked Claude to use a connector's tool, the engineer needs the proxy's record of that request. In a Claude Enterprise MCP tunnel running on Docker Compose, the window for fetching it with the command below is 2 minutes from the call.

```bash
docker compose logs --since 2m mcp-proxy | grep "request completed"
```

The first part reads recent output from the tunnel's proxy service, `mcp-proxy`. The `grep` part narrows that output to finished requests, which the proxy logs as `request completed`.